**We fall back from Claude Opus 4.6 to Sonnet 4.6 under load. Do I need separate constants for the tool prompt tokens?**

One pair of numbers covers both models. Claude Opus 4.6 and Claude Sonnet 4.6 have the same tool use system prompt size on the Claude API: 497 tokens when `tool_choice` is `auto` or `none`, and 589 tokens when it is `any` or `tool`. That system prompt is the one the API adds automatically to enable tool use, and the counts assume at least one tool is provided. The value to branch on is `tool_choice`, where requiring a call adds 92 tokens on either model. The match concerns token counts only, so check each model's price separately.